A privacy program manager at a streaming service confirms that a new vendor contract involves no bank data, health records, school files or children's data. He assumes federal sector rules are off the table and wants to be sure before moving on.

They may not be. After GLBA, HIPAA, FERPA and COPPA, the dpa-review skill in Anthropic's claude-for-legal privacy-legal plugin asks whether the Data Processing Agreement touches another sectoral federal regime. Its list is:

- VPPA for video-viewing records
- CPNI for carrier data
- DPPA for DMV records
- TCPA / Shaken-Stir for call/SMS
- GLBA Reg S-P for broker-dealers
- §5 of the FTC Act for unfair or deceptive practices around sensitive data

If the vendor will process viewing records, the VPPA entry is the one that matches. The skill says that a federal overlay of this kind usually supplies the controlling substantive restriction.